# Questions about the storage fields in `inference_data_privacy`

These answers cover attaching a customer-owned Amazon S3 bucket to a workspace through the Claude Admin API, under Enterprise Frontier Safeguards (EFS, beta). The workspace's `inference_data_privacy` settings include `safeguards_storage`, which names the bucket for Sealed Safety Data.

**How do Transcripts and Safety Cases get to my bucket?**
Give `inference_data_privacy.transcripts_storage` the type `external` and the ID you used for `safeguards_storage`. In the Claude Console, the matching setting is **Safety Case and Transcript storage**.

**Do the two fields need separate requests?**
No. A single request can set both. If either field fails a check, Anthropic halts the request as a whole.

**What is `transcripts_storage_required` asking for?**
It means the request you sent has to include `transcripts_storage` too.

**Why did I get `storage_profile_mismatch`?**
The bucket and the workspace differ in user profile. They must share one, or both go without. The error's `message` states the next step.

**Which attach errors involve Anthropic Human Review?**
EFS needs that review off, and three codes can relate to it. `human_review_on_with_external_storage` says the review is on, which you fix by setting `human_review` to type `disabled` in that request. `approval_required` says Anthropic hasn't given your organization approval to turn it off. `workspace_policy_violation` says your organization's policy rejects the request, and a requirement for Anthropic Human Review is one possible cause.

**Where do I find the code?**
It is in `error.details.error_code` on the failed response.